TypeScript projects that need Claude API version `2026-10-21` have to move past the SDK releases numbered below 1. Requests from an Anthropic SDK use whichever API version was current at the release of its major version, and the first TypeScript release on `2026-10-21` is `@anthropic-ai/sdk` 1.0.0. When the requests go through Amazon Bedrock, that API version covers Claude 4.7 and later models only.